Copying the pattern from a working list download, the developer of a clothing size-guide chatbot called the Python SDK to flag a retailer as eligible for zero data retention (ZDR). The update returned `400`.

The SDK and CLI send the `platform-efs-attestation-2026-11-05` beta automatically for eligibility list requests, but not for the user profile update. There the caller uses the beta method and passes the beta:

```python
import anthropic

client = anthropic.Anthropic()

profile = client.beta.user_profiles.update(
    "uprof_011CZkZCu8hGbp5mYRQgUmz9",
    policy_attestations={
        "efs_edc_20261119": {
            "type": "list",
            "eligibility_list_id": "elst_011CZkZEw1jJdr7oATSiWoB2",
        },
    },
    betas=["platform-efs-attestation-2026-11-05"],
)

print(profile.policy_attestations)
```

Both IDs are placeholders for the company's own. Over HTTP, the header is `anthropic-beta: platform-efs-attestation-2026-11-05`, with no beta whose name starts with `user-profiles-` beside it. The response shows the mark in `policy_attestations`, and retrieving the profile to read the mark later needs the same beta header.